After a team picks a different Claude model in the course of a cost-reduction search, the caching health check has to be run once more, even if it passed earlier. Skipping it risks recording a cost figure distorted by a cache that is not being read. The reason for the repeat is how the cache is scoped: Claude's prompt cache is per-model.